The Admin and Billing roles are the two roles that permit someone to approve an app for Linked billing, the Claude API beta in which a customer's organization pays for an app's usage. Either role is enough. The person must hold it in the specific Claude organization being linked, so having the role in a different organization does not qualify them to link this one.